Seven days is the safety reporting deadline for fatal or life-threatening events in a drug study, and 15 days applies to unexpected related serious adverse events. Each year a report addresses progress, safety, amendments and updates to the Investigator's Brochure (IB). Such a study needs IRB (institutional review board) approval, informed consent under 21 CFR 50, and an Investigational New Drug (IND) submission, which FDA reviews for 30 days; absent a hold, the study may go ahead. Anthropic's clinical-trial-protocol skill gives these 21 CFR 312 requirements in Section 10.6.